Confirming that a Claude Code plugin skill is ready takes eight checks, a process that differs from validation of generic skills. Verify that scripts are executable and work correctly, examples are complete and correct, and every referenced file exists. Confirm that SKILL.md stays lean at ~1,500-2,000 words with detail moved to references/, uses imperative/infinitive form instead of second person, and carries frontmatter with name and description, the description including specific user queries as triggers. The skill directory belongs in `plugin-name/skills/skill-name/`. These checks form Step 5, Validate and Test, of the skill-development skill in Anthropic's plugin-dev plugin (anthropics/claude-plugins-official).